`CMA_INFERENCE__PROVIDER` is the environment variable for `inference.provider`, the setting that picks the destination of model calls from a self-hosted Claude Managed Agents server. It takes one of five values: `anthropic`, `bedrock`, `vertex`, `foundry`, or `gateway`. Left unset, it is `anthropic`. Many other `inference` settings apply to only some of these values. For example, `inference.api` is for `bedrock` alone and `inference.project_id` is for `vertex` alone.